**Rendering participant videos depends on event listeners in Zoom's web Video SDK**

Rendering the videos of participants in a Zoom Video SDK for Web session requires the app to listen for events, because the SDK follows an event-driven design. The Zoom plugin's video-sdk/web skill treats this as mandatory, writing "You MUST listen for events to render participant videos". Of the events the SDK emits, the skill singles out three as key: `user-added`, `user-removed` and `peer-video-state-change`.